**Q: My manager wants a spreadsheet of what Code Review costs us per repository, ideally week by week. Do I have to copy the numbers out by hand?**

No, there is an export. The Claude Code 2.1.323 release (November 12, 2026) added a Download CSV button to Code Review admin settings, and it exports review costs per repository. You have two choices to make. The period can be by month, week or day, so weekly figures are available. The coverage can be one repository, one GitHub organization, or all of them. For your manager's request, choose weekly costs and either your GitHub organization or all. The button is located in Code Review's admin settings.